**Questions and answers about the Semgrep Guardian plugin**

**Which Claude marketplace plugin checks code written by an AI agent for security problems?**
Semgrep Guardian does this. According to its marketplace listing, it "Scans agent-generated code for security vulnerabilities." Agent-generated code is code that an AI agent has produced, and a security vulnerability is a flaw that could be exploited to attack the software.

**Where is Semgrep Guardian listed?**
It appears among the plugins in the Claude marketplace on claude.com. The address of its page is https://claude.com/marketplace/plugins/semgrep-guardian.

**Does the listing carry any label from Anthropic?**
Yes. The Semgrep Guardian entry is marked "Anthropic verified."

**When does the plugin match a developer's need?**
Consider a developer who has an agent write a new feature and then wants the resulting code examined for security weaknesses. That situation fits the listing's description on both counts: the code came from an agent, and the concern is vulnerabilities. Semgrep Guardian is the plugin listed for scanning that kind of code for that kind of problem.